**Thinking of gating CI on `prefix_diff.py --scan` for our Claude Sonnet 5.5 migration: pass on zero leads, fail otherwise. Sound?**

Both halves of that gate misread the scan. Its job is to point at code that might rewrite already-sent content, which breaks preserved thinking, the Claude API check binding `thinking` blocks to the conversation before them. Zero leads proves nothing about compliance, because an application can always express an edit in words the patterns don't know. Leads, in turn, are a reading list, not confirmed bugs. The instrument for finding edits is the pair diff of consecutive requests:

```text
python3 shared/preserved-thinking-migration/prefix_diff.py captures/conversation-0001.jsonl
```

It reports `MATCH` or `MISMATCH` per pair. A pair whose later request replays zero thinking blocks proves nothing either.